After a piano-tuning service moved its appointments MCP server to a new subdomain, the developer updated the agent's definition. The server is declared, a vault is attached, and every call now fails to authenticate.

In Claude Managed Agents (beta), the vault credential's `mcp_server_url` must refer to the same server as the agent's `mcp_servers[].url`. Here the credential still holds `https://tools.example.com/mcp` while the agent declares `https://appointments.example.com/mcp`. A different subdomain prevents a match, as does a different path or a non-default port.

Cosmetic differences are not worth chasing. Both URLs are normalized before comparison: scheme and host are lowercased, and default ports and trailing slashes are stripped. `https://Appointments.Example.com/mcp/` would therefore match the agent's address. The remedy is to supply, through the session's `vault_ids`, a credential whose `mcp_server_url` has the same subdomain, path and port as the declared server.